While drafting a timeline for his team's project retrospective, Tomás wrote a single line saying that in mid-2024 Claude gained both a new Sonnet model and the ability to call a developer's own functions. He assumed they shipped together.

They were two separate releases. Tool use, the feature in which Claude requests a tool and the developer's code runs it, became generally available on May 30, 2024. The Claude 3.5 Sonnet model became generally available three weeks later, on June 20, 2024. These dates come from a reference answer in the Claude Cookbook guide to retrieval augmented generation (RAG), published in July 2024. In that guide's recorded evaluation, an answer that put both releases on June 20, 2024 was marked incorrect.

Tomás's timeline needs two entries: tool use on May 30, 2024, followed by Claude 3.5 Sonnet on June 20, 2024.